A newsroom fact-checking tool lets Claude search, open pages and run calculations several times within one request. The developer wants each round to reuse what earlier rounds gathered, but these steps happen on the API's side, where he has no chance to insert markers between them.

The Claude API does this itself. When the model uses a server tool such as web search, web fetch or code execution, the API automatically places a cache breakpoint on the server tool result before running the next iteration of the agentic loop. Later iterations within the same request read the growing prefix from cache instead of reprocessing it.

One condition applies: the request must already have prompt caching enabled, with at least one `cache_control` marker. He can add `"cache_control": {"type": "ephemeral"}` to the last tool in the `tools` array. Requests without prompt caching don't receive the automatic breakpoint.